The yearly meeting with limited partners (LPs) is three weeks away, and the investor relations lead at a growth fund has not started the slides. He needs current numbers and wants the presentation to look like it came from his firm. The Carta Investors plugin for Claude includes a skill named carta-agm-deck-builder, which builds a branded AGM (annual general meeting) slide deck for LPs. It draws on the fund manager's live Carta fund data. That data includes performance and the NAV (net asset value) trend, benchmarks, portfolio companies, capital deployed and LP geography. With Carta Investors added from the Claude marketplace, he can have carta-agm-deck-builder assemble the deck from those fund figures. The plugin's skills work via the Carta MCP server.